`claude_project_id`, the project ID on a row, is one of two things to compare when a project fills several rows in Claude Platform's Usage and Cost Analytics API (beta header `analytics-usage-cost-2026-08-24`). The other is the tag value. Matching IDs and values mean that `time_bucket_width` or another grouped dimension gave each period or combination a row. Matching IDs with different values mean that the tag value was set, changed, or removed during the range, with a row for each value that has usage or cost. Different IDs mean that the project was upgraded. All three cases are expected.